More than 23,000 developers at a single company were using Claude Code when Anthropic published a customer case study about that company's deployment. Adoption there began early: the case study counts the organization among the earliest adopters, in 2025. The company is Mercado Libre, which has operations in 18 countries and works in e-commerce and financial technology in Latin America.